**What if the dependency-map review keeps failing? Does the Claude Code Migration Kit let Claude patch the script forever?**

The prompt `prompts/01-dependency-map.md` sets a limit. Claude is told to stop after three failed review rounds, or sooner if the same category of miss keeps recurring, and to bring the misses themselves to the human running the migration. A round fails when either skeptic reviewer turns up a confirmed edge that the script missed or invented. The prompt says repeated failure usually means the dependencies aren't statically discoverable, and that what to do about it is the human's decision, "not another script patch."